An admin panel for a wedding-planning service is getting a new control: "Set spending cap," meant to work on any vendor-research job already in progress. The developer's current code starts every agent with no cap and assumes one can be applied whenever a planner asks.

In Claude Managed Agents (beta), a budget, the ceiling on a session's list cost, can only be attached when the session is created. A session created without one cannot be given one afterward. A session that has a budget can have it changed or removed later.

For the control to work, the service should create each session with a budget from the start, as in this Python call:

```python
session = client.beta.sessions.create(
    agent=agent.id,
    environment_id=environment.id,
    budget={
        "type": "limit",
        "max_list_cost": {"amount": "1500", "currency": "USD"},
    },
)
```

That is 1,500 cents, or $15, and the panel can adjust it later.